**My Mac keeps running out of disk space now that I have Claude Code agents working on it all day. Is there a plugin for that?**

Yes. MSApps Mac Agent Hygiene is a plugin listed in the Claude marketplace, and its stated job is to keep a Mac that runs Claude Code agents from filling its disk. It works through two mechanisms: a LaunchAgent, which is a macOS job that the plugin runs daily, and an MCP server. Together they clear caches that can be regenerated and remove stale git worktrees, provided those worktrees are clean and already pushed. The plugin presents a plan first and applies it only after confirmation.